# Classification and covenants compared

Two steps of hiring-review, the offer-letter skill in the employment-legal plugin of Anthropic's claude-for-legal repository, require fresh research before Claude gives a view. Step 2 concerns whether a role is exempt or non-exempt. Step 3 concerns restrictive covenants.

| | Step 2: Classification | Step 3: Restrictive covenants |
|---|---|---|
| Question | Does the role support the exempt or non-exempt label? | What rules govern each covenant in the employee's jurisdiction? |
| Items examined | Salary basis, salary level, duties test | Non-compete, customer non-solicit, employee non-solicit, confidentiality/trade-secret, IP assignment |
| Why the skill says rules vary | Several states index thresholds annually, and several tier them by employer size | Legislation, agency action and litigation have shifted non-compete enforceability in multiple states in recent years |
| Standard | Cite primary sources, verify currency | Cite primary sources, verify currency |

The classification tests are short. Salary basis means a fixed salary regardless of hours, salary level means pay above the applicable federal and state thresholds, and the duties test means the job really involves the exempt duties. Before calling an exemption, Claude is told to identify the currently operative thresholds and the applicable duties tests. An offer marked exempt whose role description does not support the duties is flagged, because misclassification is expensive.

Covenant research has a longer list, and each covenant type follows its own rules. Claude is told not to trust prior memory of which states permit non-competes. It is to note income thresholds that condition enforceability; notice, consideration or garden-leave requirements; industry carve-outs such as healthcare and broadcasting; duration and geographic-scope reasonableness tests; and, for out-of-state covenants, choice-of-law and choice-of-forum enforceability.